Every month, an accounting firm finds a pile of Claude spending that belongs to no department. A developer is building a reminder bot that nudges the people responsible, and so far the list has come from asking around the office.

The Usage and Cost Analytics API can produce that list. Start from the cost request normally grouped by `tags.claude_apps[cost_code]`, which counts chat and session tags along with claude.ai projects, and make two changes. Group by `actor` in place of the tag, and add a `claude_apps` filter with an empty value. In a URL, the filter is:

```
tags[claude_apps][cost_code][]=
```

Put the firm's own tag key where `cost_code` appears. The result shows who has usage with no tag value. The bot's wording should allow that some cost has no value even for members who tag everything. The feature is in beta for eligible Claude Enterprise organizations.